A part with no current routing still has to be quoted, and two Claude for Manufacturing skills then turn to stored shop figures: `quote-build` in its hours ladder and `rfq-to-quote` in its design step. They find work centers, cell, setup hours, tool change minutes and basis for each machine class; SFM (surface feet per minute), chip load in ipt (inches per tooth) and basis for each material and tool class; plus a variance flag threshold and a stale interval. All of it is scoped to a site and kept under `### Machining data` in the plant profile.